A junior engineer at a bicycle rental company has a working Python call to Claude on Amazon Bedrock. He has also written a paragraph describing how the assistant should behave as a rental desk clerk. He can't work out where that paragraph goes in the request.

The paragraph is a system prompt, the text that tells Claude which role to adopt. On Amazon Bedrock it goes to the `converse` function through the top-level `system` parameter, next to `modelId` and `messages` and not inside the list of messages:

```python
response = client.converse(modelId=model_id, messages=messages, system=[{"text": system_prompt}])
```

Here `client` is his Bedrock client, `model_id` identifies the Claude model, `messages` holds the conversation and `system_prompt` is his paragraph. The prompt is wrapped in a list holding a dictionary with a `"text"` key, and it must contain at least one character.